Mei-Ling designed her company's order-processing service, and several of her decisions are easy to overlook when someone adds a feature. Background jobs go through one particular queue, and calls to outside vendors need protection against hangs. She wonders where to record this for the assistant her team codes with.

Architecture Notes is the heading for this in the sample project-level CLAUDE.md from Anthropic's guide "Scaling agentic coding across your organization":

```markdown
## Architecture Notes
- Task scheduling uses Redis queues for job management
- All external API calls must include retry logic and timeouts
- Database queries should use connection pooling for performance
```

The sample mixes design facts with constraints. The first bullet states which queue technology manages jobs. The second requires retry logic and timeouts on all external API calls, and the third asks for connection pooling for database query performance. Redis is the sample project's choice, so Mei-Ling names her own queue.